Getting from a creative brief to a finished piece involves planning the work, producing the assets and putting them together. On Runway Creative, an AI platform for video, image and audio generation and editing, a single agent handles all three of those jobs. That agent sits at the center of the platform, is powered by Claude, and is called Runway Agent.